To have Claude apps gateway call Google Cloud's Agent Platform as the service account that its runtime already uses, you rely on Application Default Credentials. Model availability determines where those calls go: pick a region in which every model your developers use is offered, or pick `global`. Both choices are written in the `upstreams` block of `gateway.yaml`, the location in `region` and the credential behavior as an empty object, `auth: {}`.

```yaml
upstreams:
  - provider: vertex
    region: global
    project_id: <your-project>
    auth: {}
```